A sports-news aggregator runs Claude Sonnet 5 on Amazon Bedrock as `au.anthropic.claude-sonnet-5` and is opening a Japanese edition. The developer wants to swap `au` for `jp`, and is also weighing a move to Claude Fable 5.2.

Those leading letters are inference profile prefixes, which set where AWS routes a `bedrock-runtime` request, and neither model is listed with `jp`. Three models take `global`, `us`, `eu` and `au` but lack `jp`:

- Claude Opus 5: `anthropic.claude-opus-5`
- Claude Opus 4.6: `anthropic.claude-opus-4-6-v1`
- Claude Sonnet 5: `anthropic.claude-sonnet-5`

Three others take just `global`, `us` and `eu`:

- Claude Fable 5.2: `anthropic.claude-fable-5-2`
- Claude Mythos 5.2 (limited availability): `anthropic.claude-mythos-5-2`
- Claude Opus 4.5 (deprecated): `anthropic.claude-opus-4-5-20251101-v1:0`

Moving to Claude Fable 5.2 would therefore cost the `au` prefix too. The new edition can use `global.anthropic.claude-sonnet-5`, or a model listed with `jp`, such as Claude Sonnet 5.5.